**Minimal Python call to start Claude's tool runner and see the messages?**

Call `client.beta.messages.tool_runner(...)` in the Anthropic Python SDK, then iterate over the runner it returns. The feature is in beta. Functions decorated with `@beta_tool` go directly into the `tools` list, with no separate schema to pass.

```python
from anthropic import Anthropic, beta_tool

client = Anthropic()


@beta_tool
def calculate_sum(a: int, b: int) -> str:
    """Add two numbers together.

    Args:
        a: First number
        b: Second number
    """
    return str(a + b)


runner = client.beta.messages.tool_runner(
    model="claude-opus-5-6",
    max_tokens=1024,
    tools=[calculate_sum],
    messages=[{"role": "user", "content": "What's 15 + 27?"}],
)
for message in runner:
    print(message)
```

The `for message in runner:` loop gives you each message, while the runner executes `calculate_sum` whenever it is called. Several tools are listed together, as in `tools=[get_weather, calculate_sum]`.